**Not using the tool runner; I'm handling a `run_tests` custom tool by hand in Go. What's the full sequence for answering a Claude Managed Agents session?**

Start with the call's `evaluated_permission`. Confirm an `ask` before the tool runs, and leave a `deny` unexecuted and unanswered. Once the tool has produced output, send an event to the session with `client.Beta.Sessions.Events.Send`. The event is an `anthropic.BetaManagedAgentsEventParamsUnion` with its `OfUserCustomToolResult` variant filled in: `CustomToolUseID` names the `agent.custom_tool_use` event being answered, and `Content` carries the output.

```go
_, err = client.Beta.Sessions.Events.Send(ctx, session.ID, anthropic.BetaSessionEventSendParams{
    Events: []anthropic.BetaManagedAgentsEventParamsUnion{{
        OfUserCustomToolResult: &anthropic.BetaManagedAgentsUserCustomToolResultEventParams{
            CustomToolUseID: "sevt_abc123",
            Content: []anthropic.BetaManagedAgentsUserCustomToolResultEventParamsContentUnion{{
                OfText: &anthropic.BetaManagedAgentsTextBlockParam{Text: "All 42 tests passed."},
            }},
        },
    }},
})
if err != nil {
    panic(err)
}
```